The Zoom RTMS heartbeat timeout differs slightly between the two WebSocket connections. On the signaling connection, which handles authentication and session control, it is about 60 seconds without a heartbeat response. On the media connection, which carries audio, video, transcript, chat and screen share data, it is about 65 seconds. The Zoom plugin's RTMS connection architecture guide in anthropics/knowledge-work-plugins gives both as approximate figures and warns that failing to respond closes the connection.